**Q: First time opening agent view in Claude Code, and there's no list of anything, just some headings with text under them. Did it fail to load?**

Nothing failed. That's what agent view, a research preview feature opened with `claude agents`, looks like before you dispatch your first session. In place of the session list, it shows the empty section headers with a description under each one, plus a one-line explanation above the input.

To get started, type a prompt in the input at the bottom of the screen and press `Enter`. That dispatches your first background session, a full Claude Code conversation that keeps running without a terminal attached. Write the prompt as a task description, such as `investigate the flaky checkout test`. The table fills in as sessions start.